**Filing Linear tickets from a channel thread**

A team that discusses bugs in channel threads may want those discussions turned into tickets, and may want status updates posted as the work moves along. Claude can handle both tasks from the thread itself once Linear is connected to Claude Tag. The condition is that the connector must be on in the channel where the thread lives. The piece that makes this possible is Claude Tag's Linear connector.